**When Claude Code says an argument is missing**

You pick a prompt from an MCP server in Claude Code, press Enter, and get a reply about a missing argument while the saved message stays unsent. This happens when nothing was typed for a value the prompt needs. Entering `/mcp__rooms__book_team_meeting` with no date produces a reply naming `day`, whereas `/mcp__rooms__book_team_meeting 2027-03-01` runs. The cause is that `day` is a required argument of that prompt.